**When the Claude Code screen flickers or jumps**

A developer watches Claude work in the terminal and sees the screen flicker, or finds that the scroll position keeps jumping. Claude Code's remedy for both symptoms is a mode in which scrolling takes place within Claude Code, driven by the mouse or PageUp, in place of the scrollback that the terminal provides natively. That mode is called fullscreen rendering. Screen reader mode is the exception: apart from attached background sessions, Claude Code stays in plain scrolling text there, so this fix isn't available.